A managing director is preparing for a meeting and asks her associate what files she will actually receive from the valuation of a hotel chain. If the associate uses the DCF (discounted cash flow) command in the financial-analysis plugin of Anthropic's anthropics/financial-services repository, the final step calls for three deliverables.

The first is a comps analysis spreadsheet (.xlsx) with peer trading multiples, comps being comparable public companies. The second is the DCF model (.xlsx), containing Bear/Base/Bull scenarios, sensitivity tables such as WACC (weighted average cost of capital) vs terminal growth, and a valuation summary with implied upside or downside. The third is a summary explaining the key valuation drivers, how comps informed the analysis, and the risks and sensitivities to watch. The repository's README describes such output as draft work product for review by a qualified professional.